**Adding, listing and fetching versions of an organization plugin**

Versions belong to a plugin, so their paths begin with /v1/organizations/plugins/{plugin_id}/versions. A GET there lists them as `SyncPageCursor[PluginVersion]`, a POST adds one, and a GET with /{version} appended fetches one; the last two yield a `PluginVersion`. Argument order differs in the Anthropic Python SDK: listing and creating start with `plugin_id`, while fetching starts with `version` and passes `plugin_id` by keyword. The methods are `list`, `create` and `retrieve` on `client.organization.plugins.versions`.

```python
versions_api = client.organization.plugins.versions
all_versions = versions_api.list(plugin_id, **params)
one_version = versions_api.retrieve(version, plugin_id=plugin_id)
```